Now and then a weather briefing service for sailors gets status 529 in place of its usual JSON forecast summary. The developer starts picking through the schema for a mistake, since the failure arrives before any text from Claude.

The service uses JSON outputs, the structured outputs feature in which Claude's response follows a JSON Schema. The Claude API compiles such a schema before Claude runs, and while it is busy compiling schemas, a request can come back with a 529 `overloaded_error`. The right response is to retry later, so the service should wait and send the briefing request again.

The platform affects how to read the status. On Amazon Bedrock and Claude Models on Google Cloud (Google managed), a 529 is also what comes back when the organization has used up its share of compile time.